A custom computer use environment is a developer-built setup in which Claude's computer use tool, the feature that gives Claude screenshot, mouse and keyboard control, actually runs. It has four required parts:

- a virtualized or containerized environment suitable for computer use with Claude
- an implementation of the tool's actions
- an agent loop that talks to the Claude API and runs the `tool_use` results through that implementation
- an API or UI that accepts user input and starts the loop

Anthropic's reference implementation already contains these components, so a custom build is for teams whose needs call for their own setup.